Quotes at a translation agency begin with a header that shows the source document's name and how large it is. The document was uploaded to Claude earlier, and the quoting service holds only its ID. The developer has been guessing at method names in the editor without finding the one that describes a single stored document.

The method is named `retrieveMetadata`, and it sits on `client.files` in the TypeScript SDK for the Claude Files API. Given a file ID, it resolves to an object that describes the file:

```typescript
import Anthropic from "@anthropic-ai/sdk";

const client = new Anthropic();

const meta = await client.files.retrieveMetadata("file_011CNha8iCJcU1wXNR6q4V8w");
console.log(meta.filename, meta.size_bytes);
```

`meta.filename` is the file's name, and `meta.size_bytes` is its size counted in bytes. No beta header is sent, provided the SDK is version 0.119.0 or later. The Files API can't be used through Amazon Bedrock or Google Vertex AI.